**Q: I run a small design studio and I'm paying for an individual Claude subscription with a card that has my own name on it. I'd really like the studio's name on the invoices instead. Is that doable?**

Yes. A business on an individual paid Claude account can use a name other than the one tied to its payment method. Go to Settings > Billing, and while adding or updating the payment method, check the "Use a different name on invoices" box. Then type the studio's name into the "Bill to" field so that it shows correctly on your invoice. Do this early, because updates to billing details only affect future billing cycles, and invoices that are already completed can't be changed retroactively.